**Claude Tag in Slack Connect channels: off by default**

Slack Connect channels are Slack channels shared with another company. Claude Tag, the Claude app you reach with `@Claude`, is off in these channels by default, and it posts no notice there to tell you so. A mention therefore gets no answer at all. An Owner or a Claude Tag admin can turn Claude on for Slack Connect channels. If Claude has been turned on and still doesn't answer, the admin can check for the cause.